**We've got a prototype that's about to carry real traffic, and honestly I'm nervous. What kind of help comes with Netlify Enterprise once we're in production?**

Netlify Enterprise offers enterprise support and SLAs (service-level agreements), according to its listing on the Claude Marketplace. The listing spells this out as three items: dedicated support, uptime guarantees and expert onboarding. It says that these are for teams moving from prototype to production at scale, which matches a prototype that is about to go live. All three appear under the heading "Scale with enterprise support and SLAs", as Netlify Enterprise's stated offer for teams at that stage.